**`file.downloadable` in the Python SDK**

`file.downloadable` separates agent outputs from your own uploads in a session's file list on a self-hosted Claude Managed Agents server (Files API in preview). The list contains both, and uploads can't be downloaded. Because file names can repeat, the code writes each output under its ID:

```python
client = Anthropic()
session_id = os.environ["SESSION_ID"]
betas = ["managed-agents-2026-04-01", "self-hosted-files-2026-12-09"]

for file in client.beta.files.list(scope_id=session_id, betas=betas):
    if file.downloadable:
        with client.beta.files.with_streaming_response.download(
            file.id, betas=betas
        ) as content:
            content.stream_to_file(file.id)
```